Webull is a plugin listed in the Claude marketplace on claude.com. Its listing carries the tagline "Your Global Multi-Asset Trading & Analysis Powerhouse". The plugin connects a user's Webull account to Claude, and once the account is connected, the user can explore global financial markets through natural conversation with Claude. The listing page offers an "Add to Claude" link.